The bookkeeper at a small architecture studio likes to code, and he writes a script that asks Claude to tidy up project descriptions. His personal key is scoped to the organization and the workspace ID is correct, yet the call comes back with a 403.

A personal Developer API key acts as its owner, with the owner's roles. When that role in the workspace named by `anthropic-workspace-id` doesn't allow the request, the Claude API returns a 403 `permission_error` with a message such as "The account linked to this API key does not have permission for this endpoint."

In this workspace he holds the Workspace Billing role. Like Workspace User, it can't send Messages requests. He can name a workspace where his role allows API use, or ask an organization admin to change his role.